**Q: In Claude Slides, a little bar of buttons floats over the shape I picked. How do I get into it without clicking?**

That bar is the formatting toolbar, which floats over whatever is selected in the Claude Slides editor. With a free-standing object selected, press F6 to move to it.

Inside the toolbar, the Left and Right arrow keys move between buttons, Home goes to the first button, and End goes to the last. Press Return or Space to use the button you're on. Tab doesn't step through the buttons here: both Tab and Escape take you back to the object.